The finance partner at a game studio asks Ingrid, an Owner of the studio's Claude organization, why spending on Claude's pull request reviews is higher than planned and what she can adjust.

Code Review has two controls that affect spend, and both are in **Organization settings > Claude Ship** on claude.ai. The first is the review level, meaning how thorough each review is. Ingrid sets a default review level for the Claude organization. The second is when reviews run, which she can set for each repository or for a whole GitHub organization.

A higher review level raises spend, and so do more frequent reviews. Ingrid can therefore lower the default level, run reviews less often on busy repositories, or do both. These settings are available after setup, and an Owner or a Claude Ship admin is the person who decides them.